**Reference card: what Update Bundle Repositories checks**

Update Bundle Repositories belongs to the Claude Tag API (beta, Claude Enterprise organizations only). It accepts a Bundle's write access list (`repositories`), its read-only list (`read_only_repositories`), or both. The request is all or nothing: one refused entry means that nothing is stored.

*Added entry* means an entry that a current read doesn't return in that same list. Replacing `acme/*` with the narrower `acme/api` adds one. Sending a name that appeared only in an earlier read also adds one.

| Check | Refused when |
| --- | --- |
| Organization | An added entry isn't in a connected GitHub organization |
| Reach | An added entry names one repository that the GitHub App doesn't reach |
| Wildcard overlap | The write access list has `owner/*` plus a repository of that owner |
| Overlap between lists | The read-only list names a repository that the write access list in the same request covers |
| Single-list request | An added entry covers a repository that the Bundle holds in the list you didn't send |

The last row is the reason that moving a repository between lists needs both lists in one body.

**Errors caused by renames on GitHub**

| Change on GitHub | Response |
| --- | --- |
| Repository renamed | `400` with `repository_renamed` |
| Repository transferred to another connected GitHub organization | Can be the same error |
| Organization renamed, former `owner/*` entry sent | `repository_not_available` |

For `repository_renamed`, look in `error.details.current_names`. It maps every former name in your request to the name in use now, so you can correct the list and resend it. A former name isn't always refused: when another repository or organization has taken it, the API can accept it.